Conversations, tickets and user data are the three types of customer data that an AI tool can reach through Intercom's entry in the Claude marketplace. That entry's description puts it this way: the server "gives your AI tools access to customer data—conversations, tickets, and user data." The component that provides this access is called the Intercom MCP Server.